**Q: Zoom Meeting SDK AI Companion controller: same class name on every platform?**

No, each native platform names it differently. The AI Companion reference in the partner-built Zoom plugin for Claude (in Anthropic's knowledge-work-plugins repository) lists these controllers:

- Android: `InMeetingAICompanionController`
- iOS: `MobileRTCAICompanionController`
- Windows: `IMeetingAICompanionController`
- macOS: `ZoomSDKMeetingAICompanionController`

Web is the exception. Support there is limited and settings-based, because the Web SDK exposes no direct AI Companion controls and follows account settings, meeting settings and host controls instead. A cross-platform team should expect to write against four separately named native classes and handle the web build differently.